Luis added labels to the prompt in his news app, ran it once, and saw Claude pick the correct article draft where the unlabeled version had blended two drafts. He is ready to tell his team that the problem is solved.

One run isn't enough evidence. Claude's replies vary, so a single comparison of a prompt with and without XML tags is only a start. XML tags are labels in angle brackets, such as `<old_draft>` and `<new_draft>`, that show Claude what each part of a prompt is. To test a prompt many times on Claude Platform, Luis should use an eval, which is a test that measures Claude's replies against goals he sets. His goal might be that the summary covers only the new draft. The Introduction to evals course on Claude Academy shows how to do this.